**Q: Say the analysis finds nothing to fix. Am I right that the skill still writes up a document?**

You are. The reg-gap-analysis skill in the privacy-legal plugin of Anthropic's claude-for-legal repository says to write the document even when the conclusion is "no gaps, we're compliant," because it is useful evidence later that the team looked.

The output is saved as a dated markdown document. Its remediation plan table, which lists each gap with a fix, owner, due date and status, becomes a tracker, and the status is updated as items close.